**An event ID, a verdict and an optional note**

Releasing or refusing a tool call that is waiting in Claude Managed Agents takes two required pieces of information and, for a refusal, possibly a third. You identify the call by its `sevt_...` event ID in `tool_use_id`, you state `"allow"` or `"deny"` in `result`, and on a deny you may explain yourself in `deny_message`. First check that the call's event has an `evaluated_permission` of `"ask"`, since the API answers 400 otherwise. These fields make up the `user.tool_confirmation` event.

```json
{ "type": "user.tool_confirmation", "tool_use_id": "sevt_abc123", "result": "allow" }
```